Requests from a restaurant chain's menu-translation script are being refused. The script runs the `ant` command-line tool (1.43.0 or later) through a Google Cloud project, and its author had filled in every workspace setting she could find.

One of those settings is the problem. `ANTHROPIC_WORKSPACE_ID` and the `--workspace-id` flag make `ant` send a header that Claude Models on Google Cloud (Anthropic managed) refuses. On this platform, the Anthropic-operated Claude API behind Google credentials, the workspace ID travels in the URL.

She unsets the variable, drops the flag, and keeps the Google Cloud form of the setting:

```bash
unset ANTHROPIC_WORKSPACE_ID
export ANTHROPIC_GOOGLE_CLOUD_WORKSPACE_ID=wrkspc_...
```

On the command line, the flag that fits this platform is `--google-cloud-workspace-id`.